**Q: New advisor here. Prospects hand me blurry scans and old statements all the time. Am I right that the intake skill will point those problems out and not paper over them?**

That's right. The prospect-intake skill in Anthropic's Claude for Financial Advisors plugin tells Claude to normalize everything into one consolidated view across all of the prospect's files and accounts, and to flag data-quality problems as it goes "rather than silently working around them." It names four problems to flag: illegible or partial scans, missing cost basis, stale statement dates, and accounts that appear duplicated across files. Your blurry scans and old statements fall under the first and third.